**Claude's advice on my research feels bland, and I'm tired of re-explaining my project at the start of each conversation. Is the tool just not suited to my field?**

The likelier cause is missing context. AIs such as Claude tend to give generic answers unless they have context about your work. It helps to build a system where the AI can access the information it needs, so you aren't starting from scratch in every conversation. Standing instructions, which you save in Claude's Settings so they apply to future chats, are one way to do this. Claude Academy's "AI Fluency for Scientists (beta)" course has a section on the topic, aimed at an AI that already knows your research, methods and goals.